`agent`, a required field on CreateSession in Claude Managed Agents (beta), decides the agent version through its shape. A string ID is shorthand for the latest version:

```json
"agent": "agent_abc123"
```

An object with `type`, `id` and `version` names one specific version:

```json
"agent": { "type": "agent", "id": "agent_abc123", "version": 4 }
```

The field also accepts a third form, `{type: "agent_with_overrides", id, version?, ...}`, for session-local overrides of `model`, `system`, `tools`, `mcp_servers` or `skills`.